Third-Party Integrations is a category in the Claude Cookbooks (GitHub repository anthropics/claude-cookbooks). Its first entry covers retrieval augmented generation, meaning supplementing Claude's knowledge with external data sources, and lists two such sources: vector databases, with Pinecone as the example, and web pages. Its second entry, Embeddings with Voyage AI, is a guide to creating embeddings, stored at `third_party/VoyageAI/how_to_create_embeddings.md`.